**Sizing the savings from fallback credit**

*Building a cost model. Which tokens does the credit touch?*

Only the tokens that the refused request read from the prompt cache. Each Claude model keeps its own cache, so a retry on another model writes the conversation again, and writes cost more than reads. Fallback credit, a Messages API beta, bills the portion that the first model read from its cache at the read price on the retry. Everything else, including the refusal itself and the retry's other tokens, is billed as usual.

For example, suppose 100,000 tokens were cached and the fallback model's input price is $5 USD per million tokens. Caching them again costs $0.625 USD without the token and $0.05 USD with it. Cache read prices differ by model, so use your fallback model's rates.